A network engineer's office sends outbound traffic through a proxy that intercepts TLS. All the policy proofs pass on her machine, yet she doubts that a read-only rule really blocks writes there.

Her doubt matches a warning in the `openshell-policy` quickstart (anthropics/claude-quickstarts). A proof compares two files, and whether an NVIDIA OpenShell sandbox then holds the line depends on where it runs. Behind an egress proxy that intercepts TLS, for example, OpenShell sees no requests, and method and path limits are not enforced. One step tests the host rather than the quickstart's code:

```sh
make enforce-check         # one throwaway sandbox, four requests, four "ok" lines
```

The check sends a read, a write, a request to another host and a request from another program, and looks for OpenShell's own decision on each.